**How much protection against prompt injection do I get from the "URL must already be in the session" check?**

You get partial protection. In Claude Managed Agents (beta), limiting `web_fetch` to URLs already seen in the session makes it less likely that injected text assembles a URL carrying private data. New URLs can still enter through end-user text, search results, fetched pages and custom tool results, so leave `allowed_domains` set on the tool. That list doesn't govern the `bash` tool, so restrict the environment's network too: set `networking.type` to `limited` with only the hosts the agent needs. If you know the Messages API, it applies a similar URL rule, but its list of accepted places is different, so don't assume the two match.